An RBAC Group's ID does not have to be typed by hand when adding a User to that group with the Anthropic Terraform provider. It can come from an `anthropic_rbac_group` resource through a reference to its `id`, while the User is named by a literal string, here a sample ID starting with `user_`:

```terraform
rbac_group_id = anthropic_rbac_group.example_rbac_group.id
user_id       = "user_01WxYzAbCdEfGhJkMnPqRsTu"
```

These two lines form the body of the provider's documented example for the `anthropic_rbac_group_member` resource.